**How three srt functions take filesystem lists**

`getDefaultWritePaths()` and `expandWindowsFsPaths()` in Anthropic Sandbox Runtime (srt) take the filesystem lists as configured. `wrapCommandWithSandboxLinux()` differs: it takes every path it is handed for a name, as bubblewrap, the Linux sandboxing primitive srt uses, does. It skips a string in `allowOnly` that has `*`, `?`, `[` or `]` and is not the name of a path under srt's rule for deciding whether such an entry exists on disk.